**Claude for Intune and Block unmanaged apps**

Claude for Intune is a Claude Mobile app available for iOS on Enterprise plans, and an organization has to set it up before members can use it. It is the app that keeps working under Block unmanaged apps, an option of the Mobile app restriction setting that blocks Claude for iOS and Claude for Android. If Claude for Intune hasn't been set up, that option leaves users with no mobile app.